**Questions and answers: product-specific behavior in Compliance API local sessions**

Local sessions are conversations that Claude Enterprise users run on their own machines. The Compliance API returns them, with coverage of some products in beta.

**How do I tell which product a session came from?**
Read `product_surface`, a string or `null`. A `null` means the product was not recorded.

| Product | Value |
| --- | --- |
| Cowork in Claude Desktop | `cowork` |
| Claude Code | `claude_code` |
| Claude Science | `claude_science` |
| Claude in Chrome built-in chat | `claude_in_chrome` |
| Claude for Microsoft 365 | `office_agents/excel`, `office_agents/powerpoint`, `office_agents/word`, `office_agents/outlook` |
| Google add-ins | `office_agents/google_docs`, `office_agents/google_sheets`, `office_agents/google_slides` |
| Either add-in family, app not recorded | `office_agents` |

**Why did a session change from `office_agents` to `office_agents/google_sheets`?**
The field reflects the latest activity, so it is not fixed. Google values have been recorded since October 5, 2026. A Google add-in session whose latest activity was on or before that date can carry the bare value, and it takes the specific one when the user works in it again.

**A user deleted a conversation in the Word add-in. Why is it still listed?**
Deletion in Claude for Microsoft 365, and in the Google Docs, Google Sheets, and Google Slides add-ins, is client-side only. The API has no `deleted_at` on local sessions, and only retention removes the record.

**Why does Claude Science show more sessions than the user had conversations?**
The app's background work, such as conversation naming, can be listed as sessions of its own. On newer app versions this includes the reviewer and delegation tracks. Also, a conversation continued across some app updates is split into two sessions.

**Why does a Claude Science transcript contain extra messages?**
Older app versions put some background work inside the conversation's transcript. This is expected.